A crossword app has a "How did you get that?" drawer beneath each solved cryptic clue, meant to show the path to the answer. The developer reads the reasoning from the Claude API response. With Claude Haiku 5.5, answers arrive correctly but the drawer has nothing to show.

Claude Haiku 5.5 omits thinking text by default, a behavior change from Claude Haiku 4.5. The model may still think, since adaptive thinking is on by default and lets it decide when and how much, but the text isn't returned unless the request asks for it.

To fill the drawer, the developer sets `thinking.display` to `"summarized"`. What comes back is summarized thinking. Adding a prompt line that tells the model to write out its reasoning is the wrong workaround: such instructions should be removed from prompts for Claude Haiku 5.5.